**Code review: a per-run usage report for Managed Agents workflows**

The change under review adds a Python helper for Claude Managed Agents (beta, header `managed-agents-2026-04-01`). It reports on a workflow run, the execution of an agent-written program whose agents work in session threads. The helper receives one page of the session's thread list as parsed JSON, and a timer calls it every few seconds with a freshly fetched page.

```python
def run_report(threads, run_id):
    mine = [t for t in threads if t.get("workflow_run_id") == run_id]
    assert len(mine) <= 1000
    return [t["list_cost"] for t in mine]
```

**One page is not the whole list.** The caller should pass each response's `next_page` as `page` until it comes back `None` or is absent. Finished runs are covered, because archived threads (status `terminated`) stay in the list.

**`list_cost` is not the run's full cost.** A total built from these values omits session runtime, and each value is rounded separately. For usage, collect `usage` and add its token counts, ignoring threads that lack it:

```python
return [t["usage"] for t in mine if t.get("usage")]
```

**The assertion is wrong.** The 1,000 limit applies to agents that a workflow starts over the run's whole life; asking for more ends the run with `thread_limit_error`. The server can rerun a failed agent on a new thread, so the thread count can exceed 1,000. The session's child-thread limit is no bound either, since a run's threads are exempt from it.

**Drop the timer.** Every list call counts toward the read limit for Managed Agents endpoints. Watch the session's event stream instead of polling.